Each month, a kernel-crash triage service at a verified organization pushes 100 million input tokens and 10 million output tokens through Claude Mythos 5.1. Its developer wants a cheaper model to trial, ideally one whose limits and defaults match so that prompt sizes and settings carry over.

Claude Fable 5.2 lines up on every listed specification except price. It costs $8 for input and $40 for output per million tokens, against $10 and $50 for Claude Mythos 5.1. At base prices, the monthly volume comes to $1,200 on Claude Fable 5.2 and $1,500 on Claude Mythos 5.1.

Both models have a 1M-token context window, 128K max output on the synchronous Messages API and a June 2026 reliable knowledge cutoff. Both use always-on adaptive thinking, in which the model decides how much to think, and both default to `high` for the effort parameter on the Claude API.